# Reading a split authorization server document line by line

In Claude Enterprise, an MCP tunnel can carry Claude's OAuth calls to a private authorization server over a route. With the split metadata method, that server's `/.well-known/oauth-authorization-server` document names one hostname for browsers and a tunnel hostname for Claude. This excerpt is for a route named `auth`:

```json
{
  "issuer": "https://auth.abc123.tunnel.anthropic.com",
  "authorization_endpoint": "https://sso.example.corp/authorize",
  "token_endpoint": "https://auth.abc123.tunnel.anthropic.com/oauth/token",
  "registration_endpoint": "https://auth.abc123.tunnel.anthropic.com/oauth/register",
  "code_challenge_methods_supported": ["S256"]
}
```

Each hostname follows from who makes the call.

- `issuer`, `token_endpoint` and `registration_endpoint` use the route's tunnel hostname, the group of values meant for Claude.
- `authorization_endpoint` is loaded by a member's browser. A tunnel hostname accepts connections only from Claude, so this line keeps a hostname that browsers can reach.
- `code_challenge_methods_supported` holds no hostname, and the edit must leave `S256` in it.

A full document may list more endpoints than the excerpt does. Any revocation or userinfo endpoint belongs with Claude's group and moves to `auth.abc123.tunnel.anthropic.com`. The MCP server uses `jwks_uri` and any introspection endpoint, so leave those on a hostname that the MCP server can reach.

The document has more readers than Claude in some organizations. Every client that fetches it, or the MCP server's edited `/.well-known/oauth-protected-resource`, is handed the same tunnel hostnames. Clients on your own network, Claude Code on a member's computer among them, lose the ability to sign in. Where such clients exist, leave both documents as they are and use **Tunnel OAuth configuration**, the connector setting that stores the URLs for Claude.